The ClickFunnels connector for Claude asks the user to set the limits of Claude's access at connection time. The user chooses exactly which ClickFunnels workspaces Claude can access and grants read/write permissions category by category. According to the connector's marketplace listing, access is scoped to those grants on every request, and Claude can never reach a workspace that the user didn't authorize.